**Q: Our ops data lives in a dozen places, and whenever somebody automates something it stays on their own laptop. Is there an example of a team fixing that with Claude?**

Airtree is the example in Anthropic's *The Founder's Playbook: Building an AI-Native Startup*. It uses Claude Cowork as the center of its operations infrastructure, uniting data that used to be scattered across a dozen different tools and teams. Sharing is the other half of the story. According to the playbook, when one person at Airtree builds a workflow automation with skills, a feature that teams can implement in Claude Cowork, everyone in the organization can use it. The guide says people use these automations to do the things on their to-do lists that never got done.